Claude Tag bundle rules and request hooks can block GitHub hosts at the self-hosted Agent Proxy for Claude Code (public beta), but the block is incomplete: sessions can keep some GitHub access through Anthropic. More of that access can stay open on two kinds of runner, one that uses Anthropic-managed git (the git access that claude.ai sets up for a session) and one that registers directly with Anthropic. An example is calls to the built-in GitHub tools, whose names start with `mcp__github__`.